An organization's **Users** page in Claude for Government gained each member's **Joined** date and a **Newest** sort in release 2026.12.07.1. In the same release, the organization's **Analytics** page received a **New members** count together with a daily chart.